An antique-map dealer shows each map three ways: the image uploaded to Claude, an archival scan of the same sheet at full resolution, and a full-screen view on a showroom kiosk. The developer planned a separate Claude API call per version to locate place names.

One call is enough. Ask Claude for pixel coordinates, then divide them by the width and height of the resized image it processed, computed with the called model's tier limits. The resulting relative coordinates in [0, 1] multiply against whichever surface is in use:

```python
rel_x, rel_y = x / resized_w, y / resized_h
on_original = (rel_x * original_width, rel_y * original_height)
on_scan = (rel_x * scan_width, rel_y * scan_height)
on_screen = (rel_x * screen_width, rel_y * screen_height)
```

When acting on a HiDPI screen, where screenshot pixels differ from logical coordinates, also divide by the display scale factor.